**Two sessions, two different errors after a downgrade. Which one survives?**

*We took self-hosted Claude Managed Agents back to a 0.16.x release. One session shows `unknown_error`; the other returns `model_request_failed_error` every turn.*

The second one can come back. A session failing with `model_request_failed_error` on every turn can continue after your next upgrade. Its message reads `The block is bound to a different conversation` on the Claude API, or `the model request failed with status 400` on other providers.

The session with `unknown_error` has ended and can't continue, even after you upgrade.

For now, start new sessions in place of both. Releases 0.16.x and earlier can't always continue a session that the newer release served.